`match` is the part of a Claude Platform Workload Identity Federation rule that accepts or refuses an incoming JWT. It offers four matchers: `subject_prefix`, `audience`, `claims` and `condition`. Populated matchers combine as a logical AND, so a token passing two of three is not accepted. One or more of `subject_prefix`, `claims` and `condition` has to be set. Anthropic rejects a block that is empty or holds only `audience`, which guards against rules accepting every token from an issuer.